**Q: So I've got a strange one-off filing that doesn't look like anything we normally handle. Will the legal-clinic plugin's `/deadlines` skill refuse to log it if it has no typical range to compare against?**

A: It will log it. The `deadlines` skill in Anthropic's claude-for-legal legal-clinic plugin normally compares a student's due date with a plausibility band, meaning the typical range for that type of deadline. When no band is known for the `type:`, as with an unusual filing or a non-standard deadline, the skill tells Claude to skip the sanity check, write the entry, and note in the `warnings:` field that no plausibility band applies. That case is separate from a band file missing for the whole jurisdiction, which triggers a hard stop at cold-start. Computing the date remains the job of you and your supervisor.